"OIDC-compatible JWT-SVIDs" is the condition a SPIFFE implementation must meet to federate with Anthropic. A JWT-SVID is a workload's SPIFFE identity in signed JSON Web Token form. Any implementation that emits such tokens can authenticate workloads to the Claude API through Workload Identity Federation. That includes SPIRE, the open-source reference implementation of the CNCF's SPIFFE standard, as well as commercial SPIFFE-conformant products.